Anthropic's case study on Copy.ai, a go-to-market AI platform, ended by looking ahead and said Claude would continue to serve as the foundation of the company's AI capabilities. Chief Marketing Officer Kyle Coleman described a future possibility: "I envision a day where a marketer could make a note in Copy.ai, and then an AI assistant could ask, 'Would you like me to draft content for these topics?'"